**Q: What does it take for an extension entry on my Server Card to get the Trusted badge in MCP Inspector, and does the badge matter?**

Three conditions must hold: the card came over HTTPS, it came from the remote URL's own origin, and no cross-origin redirect was involved.

You'll see the badge under **Extensions info** in the Server Card section of **Connection Info** (web client, Inspector 2.21.0 and later). That list shows every `extensionsInfo` entry on the remotes of the card, the static JSON document describing a remote MCP server.

The badge matters, because the Inspector only ever uses a trusted entry. The Events webhook receiver's use of signing keys is one such case. Entries that aren't trusted are displayed for information only.